On a Sunday evening, a district technology specialist is pasting screenshots into a blank presentation, trying to assemble an AI workshop that will make sense to kindergarten teachers and high school teachers alike. He also has to invent activities and work out what to say.

He does not need to build this from scratch. The Claude Academy course AI Fluency for pK-12 Train the Trainer provides a ready-to-run workshop deck, a facilitator guide and grade-band exercises. With them, an educator can walk a room of colleagues through the same journey as the main course, AI Fluency for pK-12 Educators, in their own voice. The lesson Train the trainer kit explains how to use what is included. One condition applies: the kit assumes he has built his own fluency, so he should finish the main course first if he has not.